Every night a script written by Dana, a data engineer, saves a newly issued OAuth token for her team's warehouse connector. The script sends only the token, so the stored end date still belongs to the previous one.

This is how the Claude API (beta) Update a Credential endpoint, `POST /v1/vaults/{vault_id}/credentials/{credential_id}`, treats MCP OAuth credentials in a vault. The field `expires_at` says when the access token expires, and leaving it out keeps the stored expiry. A new `access_token` sent alone therefore inherits the old date. Dana's fix is to send the two together:

```json
{
  "auth": {
    "type": "mcp_oauth",
    "access_token": "tonights-token",
    "expires_at": "2027-03-02T06:00:00Z"
  }
}
```

The value is an RFC 3339 date-time and must be in the future, so her script should use the new token's real expiry each time.